Claude for Outlook, the add-in that brings Claude into the Outlook inbox and calendar, does not support shared mailboxes. It also does not support mailboxes that a user opens as a delegate, meaning on another person's behalf. The add-in searches, triages, and moves mail only in the user's own mailbox.